When members use the Claude Science plugin in chat or Cowork, the legacy Claude Enterprise usage report may count that activity in the `chat`, `cowork` or `chat_cowork_unified` rows. An administrator estimating Claude Science usage should allow for this, since the product's own row can omit plugin use. That row is the one whose `product` field reads `science`, obtained by sending `group_by[]=product` to the Claude API's `GET /v1/organizations/analytics/usage_report` with a key that has the `read:analytics` scope.